# Keep essential telemetry on during your first rollout

During the initial rollout of Claude Desktop on third-party (3P), leave essential telemetry enabled. Once `disableEssentialTelemetry` is `true`, crashes and errors on your devices are no longer reported to Anthropic. Any request for help then depends on your own team, which must collect the application logs from each affected machine and pass them to Anthropic directly. This arrangement is called a manual support model, and turning off essential telemetry puts your organization on it.